Sam's Python agent calls several tools while preparing invoices, and he wants failed tool runs highlighted in red. His code assumes each tool's output is a string and crashes when it receives a list or nothing at all.

The shape to handle is the Python Agent SDK's `ToolResultBlock`, the tool execution result block:

```python
@dataclass
class ToolResultBlock:
    tool_use_id: str
    content: str | list[dict[str, Any]] | None = None
    is_error: bool | None = None
```

`content` can be a string, a list of dictionaries, or `None`, so Sam checks its type before formatting it. `is_error` can be `True`, `False`, or `None`, and a test such as `if block.is_error:` picks out the flagged results. `tool_use_id` is the only required field and names the tool use that the result belongs to.